**Q: My alerting assumes any blocked web call in a Claude Managed Agents session raises an error. Fetch blocks show up, but I've never seen one from search. Is the search filter even working?**

Silence is normal for search, because the two tools report their domain lists differently at run time. A `web_fetch` call to a URL outside the tool's list returns an error result to the agent: the `agent.tool_result` event has `is_error: true`, and its content names `url_not_allowed`. `web_search` silently omits results that fall outside its list, so filtering raises no error for an alert to catch. The lists in question are `allowed_domains` or `blocked_domains` on each tool's `configs` entry in `agent_toolset_20260401`.